# Briefing: The Main Finding of Anthropic's Claude Cowork Usage Study

**Subject.** Claude Cowork is Anthropic's product that offers agentic capabilities through the Claude chat interface. Anthropic examined its use in the article "How people are using Claude Cowork," based on a sample of sessions from May 11–31, 2026.

**Headline.** Roughly half of all usage in the sample was what Anthropic called "the work around the work": tasks that belong to a broad swath of jobs but are rarely anyone's core responsibility.

**Largest category.** "Business process and operations" took 33.4% of sampled sessions. It included pulling scattered updates into a single report, building onboarding checklists and reconciling spreadsheets. Anthropic explained the size of this category by its reach across roles, since people in finance, HR and administrative jobs are all likely to do such tasks.

**Runner-up.** Content creation and copywriting followed at 16.4%, less than half the leader's share. Anthropic described it as synthesis-intensive business communications work such as drafts, slide decks, posts and proposals. Marketing, communications, business development and project management were among the roles it named as likely users.

**Anthropic's interpretation.** The company described these two categories as overwhelmingly connective in nature. A spreadsheet gathers disparate data points into a context where they can be read, compared and tracked. A deck carries an idea or decision to a broader audience whose members have varying levels of context. An onboarding checklist helps a new hire tap into institutional knowledge.

**Access.** Claude Cowork is available to all Claude users. For getting started, Anthropic offers a course called "Introduction to Claude Cowork."